**Git proxy is on and the version is current, so how do I confirm a particular session got the built-in `gh`?**

Look at the `[runner:session] governed git ACTIVE` line that the Claude Code self-hosted runner logs for that session. If it shows `gh_path_shim=true`, Anthropic-managed git (the proxy enabled by `--use-anthropic-git-proxy`) is serving the session's `gh`. Anthropic makes this decision per session, so enabling the proxy doesn't guarantee it. When Anthropic doesn't serve it, the session has no `gh` at all. The built-in `gh` is for runner images without the GitHub CLI and requires Claude Code v2.1.287 or later. Self-hosted environments are in public beta on Team and Enterprise plans.